Keys and buckets that a region has retired can be looked up in a user profile's settings for Claude on Google Cloud's Agent Platform, whether the control is on or off. The Claude API's beta Get Google-Managed Data Controls endpoint sorts them so that the entry with the soonest `expires_at` comes first. Retired encryption keys are under `retired_keys` in the `cmek` control, and retired Cloud Storage buckets are under `retired_buckets` in the `storage` control.